# Troubleshooting: a Claude Code command or connector is missing

When a slash command or MCP connector is absent in Claude Code, check first how the session authenticates, because several features depend on it.

**`/voice` is not usable.** The command requires a claude.ai account. An Anthropic Console API key or a third-party provider such as Amazon Bedrock does not qualify.

**`/schedule`, `/access`, or `/eval-builder` is out of reach.** All three require signing in with a claude.ai account. `/schedule` is the command for cloud scheduled tasks. The same requirement covers cloud sessions, Claude Code on mobile, Ultrareview, Remote Control, MCP events, the Chrome extension, computer use, voice dictation, and Artifacts (Pro, Max, Ultra, Team, and Enterprise plans).

**`/design-sync` or `/import` is unavailable.** Both are unavailable on cloud providers and through a Claude apps gateway. Running `claude import` is no workaround, since it is the subcommand form of `/import` and has the same limit.

**`/list-agents` or `/peers` does not appear.** `/peers` is an alias of `/list-agents`, and both are available only in sessions where cross-session messaging is enabled. Cross-session messaging exists on every provider and needs Claude Code v2.1.224 or later on macOS and Linux, including Linux inside WSL 2. Native Windows has its own requirement. Outside a Claude subscription, messaging is limited to the same machine.

**Connectors from claude.ai do not load.** MCP servers work on every provider, but connectors from claude.ai load only when your claude.ai subscription is the active authentication method. Holding a subscription is not sufficient if the session authenticates another way.